OpenSSF Scorecard automatically scores each dependency on signals like branch protection, fuzzing coverage, signed releases and maintainer activity. It runs in CI (continuous integration) and helps identify unmaintained packages. Anthropic's guide "Zero Trust for AI Agents" points to it when advising teams to evaluate the security health of every dependency their agent infrastructure loads, reasoning that most software supply chains are mostly open source and most open-source projects have no service-level agreement.